Take a Claude app that answers questions using a PDF and the user's profile along with the typed message. Test cases made of prompt text alone would leave out part of what its entry point needs. Other apps consume images, user metadata, summarized memory of earlier conversations, a conversation prefix, or a docker image or workspace for an agent. Whatever the app actually consumes per request defines the eval input. It has no fixed schema, and for many apps it is simply a prompt string.